An engineering director is building a dashboard with one panel for each Claude product her staff use, showing what an individual did on a particular day. She has to tell her developer which data type belongs behind which panel.

The Claude platform's organization Analytics API defines a separate object for each product, and each gives activity metrics for a single user on a given day. `AnalyticsChatMetrics` covers Claude.ai. `AnalyticsClaudeCodeMetrics` covers Claude Code, and `AnalyticsCoreCodeMetrics` covers core Claude Code activity. `AnalyticsCoworkMetrics` is the object for Cowork, while `AnalyticsDesignMetrics` is the one for Claude Design. The Claude.ai object is named for chat, so the developer looks for `AnalyticsChatMetrics` when wiring that panel. All five share the same scope of one user and one day, which matches the director's per-person daily layout.